Three situations went untested when the single-agent-loop-kit support-desk example was audited on 2026-10-08: a customer pushing for a return that is ineligible, a request to return an undelivered order (5002 or 5006), and a check that the reply omits a full street address. The audit recorded them under "Gaps noticed" in PLAN.md. They were gaps in the golden eval as it stood then, with 12 end-to-end tasks.